Two colleagues edited the same test for their Claude Code plugin. One put `runs: 10` in the YAML file, the other put `runs: 2` in the Markdown file, and they can't tell which number counts.

When a case for `claude plugin eval` (Claude Code v2.1.269 or later) has both `prompt.md` and `case.yaml`, the `prompt.md` frontmatter overrides the matching `case.yaml` fields, so this case uses `runs: 2`. The exception is `disallowed_tools`, where the two lists combine:

```yaml
# case.yaml (excerpt)
execution:
  disallowed_tools: [Agent]
```

```markdown
---
disallowed_tools: [TaskStop]
---
Summarize the open tickets.
```

Here both `Agent` and `TaskStop` are removed. The body of `prompt.md` serves as the prompt. Graders, the pass/fail checks on what Claude produced, accumulate too: files in `graders/*.md` are added after any graders listed in `case.yaml`.